**My saved Access Transparency checkpoint from months ago lacks a signature from a key that's required today. Do I have to throw it out?**

You can keep using it. The rule that every required key must sign applies to checkpoints that you have just fetched from the Compliance API. A checkpoint of the transparency log (beta) that your verifier saved on an earlier run has a lighter test: one valid signature, from a key that was signing at the time you saved it.

So judge it by the date you saved it, using the key dates in Anthropic's Published key fingerprints table, and not by today's required set. If one such signature verifies, the saved checkpoint meets the signature rule.